Suppose a report-writing agent built on the Claude API costs too much per task and responds slowly. For research and knowledge work, Anthropic's published runs suggest a cheap fix: accuracy barely moved as thinking and tool-call depth were reduced. The control is effort (`output_config.effort`, where the model exposes it). Dropping from `high` to `medium` lost no measurable accuracy and cost noticeably less, while `low` took a third to a half off each task's cost in exchange for a few points. Less effort means quicker completion too. Confirm the result on your own eval, since published numbers are not guarantees.